**Q: Alice starts a session, then Bob messages it. With workload authorization grants, whose identity goes to the authorization server?**

Neither person's. Workload authorization grants (WAG, beta) belong to the agent identity feature of self-hosted Claude Managed Agents, and the grant, a short-lived JWT that your server signs and trades for an OAuth access token, names the agent. It does not identify a user. In your example, Alice and Bob both act through the same access, because anyone who can start an agent's sessions or send messages to them uses what that agent was granted. When you decide what an agent may reach on an MCP server, count everyone who can start or message its sessions.